**Q: I wrote a test MCP server for the 2026-07-28 revision. One tool changes a value and the next read returns the old value. I assumed the server would remember it between calls. Why doesn't it?**

If your handler is stateless and constructed for each request, that result is expected. Modern MCP connections are sessionless and per-request, and a handler built that way cannot keep state from one call to the next. Your write ran on a throwaway server instance, so the following read never sees the change.

The MCP Inspector's own test servers account for this. The config `test-servers/configs/subscriptions-modern-http.json` leaves out the `update_resource` tool that its legacy counterpart has, since the mutation would be invisible to the next read.